**Q: I'm curious how the people at CRED thought about AI before picking any tools. Did they ever explain their overall philosophy?**

They did, in Anthropic's customer story about CRED, the fintech platform with over 15 million users in India. The CRED team said its approach to AI was to rethink its core workflows "to create a flywheel of faster research and decision-making cycles, driving higher-quality execution." In that description, the starting point is the workflows themselves, and quicker research and quicker decisions are meant to lead to better execution. The same story says that CRED needed an agentic coding solution to streamline processes across the entire software development lifecycle, and that it selected Anthropic's Claude models.